**Flagging a tool as destructive or read-only in code**

To declare that an MCP tool deletes or overwrites and is not marked safe to retry, a Python server decorates the function:

```python
@mcp.tool(annotations={"destructiveHint": True, "idempotentHint": False})
```

A TypeScript server puts the equivalent field in the options given to `server.registerTool`:

```typescript
annotations: { destructiveHint: true, idempotentHint: false },
```

Tools that only read should all carry `readOnlyHint: true`, a practice meant to accompany the advice on splitting reads from writes in `build-mcpb/references/local-security.md`. Both snippets and that recommendation appear in the tool-design reference of the `build-mcp-server` skill, within the `mcp-server-dev` plugin.